`promptSuggestionEnabled`, the Claude Code key that shows or hides grayed-out predictions in the prompt input, does not work everywhere. Prompt suggestions need a claude.ai or Console account with telemetry on. The key has no effect on Amazon Bedrock, Google Cloud's Agent Platform, or Microsoft Foundry, nor when telemetry is turned off, for example by `DISABLE_TELEMETRY`. In those cases only this environment variable turns suggestions on:

```text
CLAUDE_CODE_ENABLE_PROMPT_SUGGESTION=1
```